Running a risk detection check in self-hosted Claude Managed Agents reviews the selected agents' sessions for risky acts. The first check begins when an administrator turns the feature on, and by default a check follows every day. Checks don't overlap, since one runs at a time. The `admin`, `developer` and `user` roles can all run a check. Seeing its cost takes `admin`, as do turning the feature on or off, selecting agents and dismissing a session.